**I'm new to all this. Someone said the Claude for Teachers page has ready-made starting points for things like rubrics. Is that true?**

That is correct. The Teachers page pictured in Anthropic's changelog entry for Claude for Teachers has a card labeled "Build a rubric" and another labeled "Plan a lesson." Each of the two cards comes with a "Try in chat" option. So the rubric starting point you heard about is there, next to one for lesson planning. Claude for Teachers is free for verified K-12 educators in the US.